Which tracing partner fits a team that wants simulations of its Claude agents alongside monitoring? Raindrop is the one described in those terms. A team looking instead for an agent engineering platform will find that description attached to LangSmith. In either case the data is an OpenTelemetry trace, a step-by-step account of one request produced by the Claude API or the Anthropic SDK and delivered using OTLP, the OpenTelemetry Protocol.